**Q: My request to Claude Fable 5 has been going for several minutes. Earlier models answered much faster. Is something broken?**

A long wait alone doesn't indicate a fault, because Claude Fable 5 takes longer turns by default. On hard tasks at higher effort settings, a single request can run for many minutes. Effort is the control that trades off intelligence, latency, and cost. Long turns are especially likely when the task involves gathering context, building something, and verifying its own work. Autonomous runs can go further and last for hours.

Teams find this one of the largest shifts when adjusting to Claude Fable 5. If tasks complete but take longer than necessary, or you want a quicker and more interactive style, reduce the effort setting.